A maintainer of anthropics/claude-code-playground, the Anthropic DevRel team's GitHub repository of Claude Code setups, skills and demos, has concluded that a participant broke the rules. She now has to choose a response that fits the offense. The repository's Code of Conduct supplies the Community Impact Guidelines, which community leaders follow in determining the consequences for any action they deem a violation. There are four numbered levels:

1. Correction
2. Warning
3. Temporary Ban
4. Permanent Ban

Each level pairs a "Community Impact", describing the kind of violation, with a "Consequence". The range runs from a private, written warning for inappropriate language at level 1 to a permanent ban from public interaction within the community at level 4. She compares the behavior with the impact descriptions and applies the matching consequence.